**Q: What can happen in Slack when my update to a Claude Tag Bundle's plugins goes through?**

Plan for two effects beyond the list changing. New code runs: the hooks and MCP servers of each added plugin execute in the sessions that use the Bundle. Work can also be interrupted, because the update can end a running session in a channel that uses the Bundle and start a new session in its place.

A Claude Tag Bundle gives Claude tools in the Slack channels and workspaces that it's attached to. The update is part of the Claude Tag API (beta, Claude Enterprise organizations only), and a key with the `write:claude_tag` scope alone can add a plugin, so restrict who holds one.